**Letting Anthropic improve Claude with your chats**

People on Claude Free, Pro or Max who are willing to have their conversations and coding sessions help improve Claude can give Anthropic that permission themselves. Granting it does not sweep in Incognito chats, which stay excluded regardless. The permission is also only one of the cases in which consumer data is used, alongside safety-review flags and other explicit opt-ins to training. The control for this choice sits in Privacy Settings and is called Model Improvement.